During a design review, Anselm, a security engineer, sketches ways a Model Context Protocol (MCP) deployment could go wrong: a token accepted by the wrong service, a trusted component tricked into acting for an attacker, a sloppy redirect. He wants the list to improve public guidance.

Threat modelling input is part of the MCP Authorization Interest Group's scope. The group catalogues authorization-related attack surfaces, namely token confusion, confused-deputy, audience mismatch, and redirect handling, to inform MCP's Security Best Practices documentation. Anselm can contribute his cases in a thread in the `#auth-ig` Discord channel. Some of his items also touch the Security IG, a related Interest Group: token-audience confusion, issuer validation, and account-linking risks sit at the boundary between the two groups.